A county communications director wants her team to have an AI assistant for drafting newsletters and summarizing public meeting notes. Her agency has already told her that this work doesn't call for a federally authorized cloud environment, and she wonders whether the standard business product is acceptable for a government office.

Anthropic's answer is Claude Enterprise. Anthropic describes it as having robust enterprise-level security features that meet many standards of highly regulated industry, and as appropriate for government uses that don't require FedRAMP authorization. FedRAMP is a certification for cloud services, and Claude Enterprise is not FedRAMP authorized today. The condition therefore decides the choice: where FedRAMP isn't required, as in her case, Claude Enterprise fits. Where an agency does need it, Anthropic's FedRAMP High offering is a separate product, Claude for Government.